With an hour left before a deadline, a litigator at an equipment leasing company wants his letter now. He has no patience for questions about privilege or admissions and would rather jump straight to the text.

The `/demand-draft` skill, from the litigation-legal plugin in Anthropic's claude-for-legal repository, normally runs a pre-draft gate. This is a checklist covering the privilege filter, admission risk, accord-and-satisfaction, FRE 408 posture, waiver scan, tone and factual accuracy. The skill's argument hint does show a flag for skipping it:

```
[slug] [--skip-gate] [--version=N]
```

Yet bypassing the gate appears on the skill's list of things it does not do. Even with `--skip-gate`, the skill tells Claude to note in the draft file that the gate was skipped and why. The failure the gate guards against is a letter that waives privilege or constitutes an admission because no one paused to check.